**Matching the format to how the numbers will be used**

How people will use a set of finance figures decides what to ask Claude for. If the team will keep checking them through the close, request a dashboard, and point it at the ledger where the request previously named the budget-vs-actuals export. If you are presenting, request slides. If a controller or another reviewer is going to read closely and make edits, request a doc. Starting from a message that asks for a doc, rewriting that one sentence changes the format, with the source change added for dashboards.